One OAuth access token per agent, fetched by the server rather than handed to it by you, is something a self-hosted Claude Managed Agents deployment can arrange. It is useful when an MCP server, such as a ticket system's, has an authorization server guarding it. The capability is part of agent identity, is in beta, and is called workload authorization grants (WAG).